# A conversation about what a finished workflow run leaves behind

Two engineers are looking at a Claude Managed Agents session. The agent in it used dynamic workflows, the beta feature that lets an agent write a program to run many agents and combine what they return. The run of that program has just ended.

**Priya:** The run is over. Is the session's transcript gone now?

**Tomas:** No. Sessions in Managed Agents are stateful resources. A transcript persists until you delete it, so this one is still stored.

**Priya:** I assumed zero data retention would apply here.

**Tomas:** Dynamic workflows aren't eligible for zero data retention, or ZDR. There's a single stated exception, which is self-hosted Managed Agents under Legacy ZDR.

**Priya:** So being self-hosted is enough?

**Tomas:** The exception is worded with both conditions: self-hosted, and under Legacy ZDR. I wouldn't quote one half without the other.

**Priya:** Is this only about the sessions endpoint? That's the one I associate with transcripts.

**Tomas:** It's wider than that. The data-handling terms apply to `/v1/agents`, `/v1/sessions` and `/v1/environments`. For all three, ZDR eligibility is limited to that exception, and none of them is eligible for HIPAA.

**Priya:** Then what should our runbook say?

**Tomas:** It should list the three endpoints with both statuses, including the exact wording of the ZDR exception. It should also say that removing a transcript is a step we take ourselves, by deleting it, because it stays stored otherwise.